A cloud architect is moving a live-transcript product into production with workers on several continents. She must decide which worker should take each incoming Zoom stream so that delay stays low.

The RTMS connection architecture guide in the partner-built Zoom plugin (anthropics/knowledge-work-plugins) recommends that, for production, connections be routed to workers in the same region as the Zoom server, for lower latency. The region can be read from the Zoom RTMS server URL, which contains a region code. An address such as `wss://rtms-sjc1.zoom.us/...` carries `sjc`, meaning San Jose, California. The other listed codes are `iad` (Washington DC), `sin` (Singapore), `fra` (Frankfurt, Germany) and `syd` (Sydney, Australia). Her router can inspect the URL from `server_urls` in the webhook payload and, on seeing `fra`, hand the stream to a worker in the Frankfurt region.